Cloud KMS key deletion has a lasting effect when the key serves as a customer-managed encryption key (CMEK) for Claude. Once the Google Cloud KMS key is deleted, Anthropic can't recover the data that it protects. The warning covers both products that accept such a key: Claude Platform, where the key is attached to a workspace, and Claude Enterprise, where the key is added to the whole organization. In neither product can the key be removed or replaced afterward.